Batches behave differently once a Claude Platform workspace has Enterprise Frontier Safeguards (EFS) on, and the organization's retention arrangement picks the outcome.

| Organization | Result in the EFS workspace |
| --- | --- |
| Has Legacy Zero Data Retention (ZDR) | New batches are refused |
| Doesn't have Legacy ZDR | Anthropic stores the batches' prompts and responses outside the organization's bucket |

Connecting a bucket therefore doesn't keep batch content in it.